**227 passed, 1 failed: the shape of the last message**

Job 12's test totals arrive after Claude returned an empty response to the result announcing that the async job was running. With that response omitted, the final `user` message sent to the Claude API holds only the outcome and the job ID:

```json
{
  "role": "user",
  "content": [
    {
      "type": "tool_result",
      "tool_use_id": "toolu_01",
      "content": "Job 12: 227 passed, 1 failed: test_login"
    }
  ]
}
```

This block replaces the call's first running result. Message threads don't let later requests change earlier messages, so there the fix is made in the application's copy, followed by a replay in a new thread.